The dated file `./out/reg-digest-<YYYY-MM-DD>.md` is the output of Reg Monitor, a regulatory-feed Managed Agent template that Anthropic publishes in claude-for-legal. Under the template's three-tier isolation, write access belongs to a tier that is kept away from untrusted documents and runs without connectors, equipped with `Read`, `Write` and `Edit`. Besides creating the file, this tier issues the `handoff_request` for Slack delivery. Its name is `digest-writer`.